**Q: One of my tool's fields has a regex `pattern` in its schema. I noticed a typo in a sample input that breaks the regex, yet Claude's API never complained. Isn't it supposed to reject that?**

Usually it does, but the check is not guaranteed. When an entry in a tool's `input_examples` (the sample inputs you give Claude) doesn't fit the tool's `input_schema`, the Claude API normally returns a 400. It may skip the check in some cases, and a schema that uses `pattern` is one of them, which matches what you saw.

A successful response therefore doesn't prove that your examples are valid. Validate every example against `input_schema` in your own application code before sending the tool definition, and fix the typo you found.